A film festival's scheduling console shows outstanding agent requests. Finished ones linger on screen, particularly those from helper agents that handled a single venue.

In Claude Managed Agents (beta), a tool call is closed once its result event is seen, and each result type names the call in its own field: `user.custom_tool_result` uses `custom_tool_use_id`, `agent.tool_result` uses `tool_use_id`, and `agent.mcp_tool_result` uses `mcp_tool_use_id`.

Subagents need extra handling. When the server closes a subagent's call, the stream may show only the thread's status. The TypeScript reference loop removes those entries from `calls`, its map of tool-call events:

```typescript
function dropThread(threadId: string) {
  for (const call of calls.values()) {
    if (call.session_thread_id === threadId) calls.delete(call.id);
  }
}
```

It invokes `dropThread(event.session_thread_id)` on `session.thread_status_terminated`, and on `session.thread_status_idle` when `stop_reason.type` isn't `requires_action`. On `session.status_terminated` or `session.deleted`, it clears every call.